# `CLAUDE.md` and `memory/` Compared: Two Tiers of Memory in the Productivity Plugin

Anthropic's productivity plugin keeps what Claude learns about a workplace in two places. When its `start` skill runs, it checks the working directory for both of them, along with `TASKS.md` (the task list) and `dashboard.html` (the visual UI). On a first run, it writes both from everything gathered during setup.

| | `CLAUDE.md` | `memory/` |
|---|---|---|
| Role | Working memory | Deep memory directory |
| Form | One file of about 50–80 lines | A directory of files |
| People | A table of nickname, full name and role | Individual profiles in `memory/people/{name}.md` |
| Vocabulary | A Terms table of acronym and expansion | `memory/glossary.md`, the "full decoder ring" of acronyms, terms, nicknames and codenames |
| Projects | A table of codename and description | Project details in `memory/projects/{name}.md` |
| Other content | A Me section and a Preferences list | `memory/context/company.md`, covering teams, tools and processes |

Nicknames appear in both tiers, as the first column of the People table in `CLAUDE.md` and as entries in the glossary. The `start` skill's notes say that nicknames are critical and that Claude should always capture how people are actually referred to.

Neither tier has to be complete on the first run. If a source of information isn't available during setup, Claude is told to skip it and note the gap. The notes add that memory grows organically through natural conversation once the bootstrap is over.